A hook that an administrator deployed to a user's device through Claude Code managed settings is not picked up when Claude Desktop on 3P works on a remote host over SSH. The reason is that the host's Claude Code ignores the device's managed settings. Covering every SSH remote session means putting the managed settings, with the hook, on the host too. For hooks that come from plugins, the remote host is where they execute, subject to limits.